An owner reading a growth brief asked about growth, not about integrations, so connector errors are kept out of the body and listed a single time in the appendix. Gathering the data commonly involves five or six systems, and the calls to them are sent together as a single batch. Both instructions to Claude make up the parallel-pull rule of growth-pulse, a skill in the Small Business plugin by Anthropic.